`aws iam enable-outbound-web-identity-federation` is the AWS CLI command that turns on outbound web identity federation, the STS capability required by Claude Platform on AWS. Run it once per AWS account:

```bash
aws iam enable-outbound-web-identity-federation
```

A response of `[ERROR] (FeatureEnabled) ... already enabled` means that the account has the setting on and you can proceed. A companion command confirms the setting and returns the account's issuer URL:

```bash
aws iam get-outbound-web-identity-federation-info
```